# Change Review: "Switch Off Public Projects as a Trial" in Claude Enterprise

**Proposed change.** An admin wants one team to share less widely. The proposal is to turn off "Public projects" for a trial period and turn it back on if people object, on the grounds that these settings are reversible.

**What the proposal gets right.** Most customization posture settings (those governing how members create and share skills, plugins, and projects) are freely reversible. They take effect from the moment of the change and leave no undo work. Loosening them costs nothing.

**What it misses.** This change tightens, and "Public projects" acts on what is already there. Projects are shared workspaces with their own context and files. Turning the setting off makes the public ones private, and re-enabling it leaves them private, so ending the trial wouldn't restore the earlier state. While it is off, no one can make a new project public, though sharing with named people or groups continues (sharing a project with a group is in beta). The Publishing setting for the organization library works the opposite way: a stricter value leaves published items in place.

**Suggested alternative.** The concern involves one group, so consider a custom role. It can switch off skill sharing and project sharing for that group's members, letting the product enforce part of a tighter rule there while everyone else keeps the looser posture.

**Where the organization's controls are.** Projects sharing is in Organization settings, which also holds the create-and-share settings for customizations, code execution, and organization instructions.